**Why an inherited root rule may not count**

A root rule marked `nested: inherit` can have no effect under a directory such as `services/billing/` that has an enforcing policy file. This happens when the root `.claude/approvals.yml` still contains `mode: observe`. An observing root contributes no rules at all beneath the directory's enforcing file, inherited or not. The cause is that Claude Approvals gives every policy file its own `mode`.